Vault credentials imported with the Anthropic Terraform provider have two kinds of gaps in their generated configuration. Secrets can't be imported, so you supply them in the credential's write-only arguments, whose names end in `_wo`. URLs are sensitive, so `mcp_server_url` and `token_endpoint` come out as `null` and need their real values. Fill in both kinds in the generated file, such as `generated.tf`, then run `terraform plan` to check and `terraform apply` to finish the import.